`latency_probe.py`, known as the probe, lives in the claude-api skill at `shared/latency-optimization/latency_probe.py`. It times one request shape of a Claude application while the application itself is not running. Instructions for running it are kept apart from the script, in `shared/latency-optimization/measuring.md` under the heading "The probe - timing one request shape". The `latency-optimize` workflow's spending rule applies throughout: nothing billed runs until the user says yes or has named a budget that covers it.